An airline's crew-briefing tool syncs the revision history of its uploaded instructions from the Claude API each hour. It saves its place between runs, loops while a "more pages" flag is true, and treats the final row as the newest revision.

All three habits depend on the Skills API's beta shape. With the optional `skills-2025-10-02` header, list responses for Agent Skills are `{ data, has_more, next_page }`, and versions come oldest first.

Without the header, which the API no longer requires, a list response is `{ data, next_page }` with no `has_more` field, so paging relies on `next_page`. `limit` accepts 1 to 1,000 and defaults to 20. Versions arrive newest first, which puts the current revision at the top of the first page.

The saved position must be discarded during migration, because a page cursor from one shape is not valid on the other.